Miguel supports a recipe-scaling MCP App for a catering business. A cook reports that she asked Claude to double the ingredient quantities on screen, and the request ended in an error. Miguel can find no sign that his code ever ran, so he starts hunting for a bug in it.

One explanation involves no bug. The doubling action is an app tool, a tool registered in a view, which is one rendered instance of the app's UI in Claude. Such a call needs a loaded view. If the view isn't loaded in the Claude page that the user has open, Claude's call isn't sent, and Claude receives an error result that says so.

Before debugging the tool, Miguel should check whether the view was loaded in the page that the cook had open when she made the request.